**Anatomy of an SOP in the process-doc skill**

A standard operating procedure (SOP) is a written account of how a business process is carried out. The process-doc skill produces one. It belongs to the Operations plugin in Anthropic's GitHub repository anthropics/knowledge-work-plugins, in the file `operations/skills/process-doc/SKILL.md`, and it documents a process as a complete SOP with flowcharts and a RACI matrix.

The skill's output follows a fixed Markdown template. Its opening lines record who owns the process, when the document was last changed and how often it is reviewed:

```markdown
## Process Document: [Process Name]
**Owner:** [Person/Team] | **Last Updated:** [Date] | **Review Cadence:** [Quarterly/Annually]
```

Eight sections follow, in this order: Purpose, Scope, RACI Matrix, Process Flow, Detailed Steps, Exceptions and Edge Cases, Metrics, and Related Documents.

The first two set the frame. Purpose says why the process exists and what it accomplishes. Scope draws the boundary by stating what is included and what is excluded.

The RACI Matrix then assigns people to the work. Its name comes from its four role columns, and every step of the process takes one row:

```markdown
| Step | Responsible | Accountable | Consulted | Informed |
|---|---|---|---|---|
| [Step] | [Who does it] | [Who owns it] | [Who to ask] | [Who to tell] |
```

The template keeps doing and owning in separate columns: the Responsible party does the step, while the Accountable party owns it. Consulted names who to ask, and Informed names who to tell.

Process Flow comes directly after the matrix and shows the sequence of the work. The template allows two forms for it, either an ASCII flowchart, drawn in plain text characters, or a step-by-step description.